Halfway through Anthropic's inventory agent tutorial, a toy store's part-time programmer suspects a bad credential: the Python script prints `[tool_use] MUG-7` and exits without saying whether the mug sells out.

Nothing is broken. The first version of `ask()` adds the question to the history and calls `send()`, the function that makes one Claude API request to `claude-opus-5-6`, a single time:

```python
messages.append({"role": "user", "content": question})
send()
```

A `tool_use` block is Claude asking the program to run a lookup, and this version never replies. The second version loops, so Claude gets the results and can finish:

```python
while True:
    response = send()
    messages.append({"role": "assistant", "content": response.content})
    if response.stop_reason != "tool_use":
        break
    results = [
        {
            "type": "tool_result",
            "tool_use_id": block.id,
            "content": RECORDS.get(str(block.input["id"]), "Not found"),
        }
        for block in response.content
        if block.type == "tool_use"
    ]
    messages.append({"role": "user", "content": results})
```

`RECORDS` is the tutorial's dictionary of made-up records.